A lakeside resident has heard that old industrial debris sits on the bottom of the water near her home and wonders whether a handful of neighbors could ever get a large company to take it out. One documented example is the Tahoe Lead Removal Project, a small North American community group profiled in an Anthropic case study on Claude Enterprise, filed under the industry category "Beneficial Deployments." The group used Claude to analyze decades of technical documentation and regulatory requirements. According to the case study, that work demonstrated the community's readiness and convinced AT&T to remove six miles of toxic lead cable from Lake Tahoe. The approach rested on understanding the documents and rules well enough to show that removal could be done.